A newer revision of the protocol has appeared, and Aisha, who coordinates releases for a travel platform, pencils in one upgrade date for both the C# service and the Ruby service that talk to AI applications. She assumes that official libraries all move forward together.

The official Model Context Protocol (MCP) SDKs do not work that way. They adopt new protocol revisions on their own schedules, so one language's SDK may support a revision that another's does not yet support. The way to find out is to check each SDK's documentation for the revisions it supports. For Aisha that means two lookups, one at csharp.sdk.modelcontextprotocol.io and one at ruby.sdk.modelcontextprotocol.io, before she fixes a date. Both SDKs are Tier 1 in the 2026-07-28 MCP documentation, but the advice to check applies to every official SDK.